Before giving individual analysts their own settings in the Claude Office add-in, an identity engineer at an asset manager blocks out an afternoon to define new directory fields. He assumes that he must design a schema first.

He can skip that step. Eight extension attributes (extra fields on a directory user) are already registered on Anthropic's Entra app, `c2995f31-…`. According to the `update-user-attrs` command of the `claude-for-msft-365-install` plugin, the admin creates no schema and only writes values. He uses Microsoft Graph to write an attribute of this form on the user, where `<key>` is one of the eight config keys:

```
extension_c2995f3111e74882b7a7ef9def0a0266_<key>
```

The add-in reads the value back as the `extn.<key>` claim in that user's ID token. A `gcp_region` value, for example, arrives as `extn.gcp_region`. This works only when the add-in's manifest contains `entra_sso=1`.